# Code Review: Porting a Session Lookup to Claude Platform on AWS

**Change under review.** A shell script fetches a Managed Agents session with the beta Get Session endpoint, `GET /v1/sessions/{session_id}`. The author moved it from the Claude API to Claude Platform on AWS by changing only the host:

```bash
curl https://aws-external-anthropic.$AWS_REGION.api.aws/v1/sessions/$SESSION_ID \
    -H "Authorization: Bearer $ANTHROPIC_API_KEY"
```

**Comment 1: the URL is right.** The endpoint has a single path parameter, the string `session_id`, and `$SESSION_ID` fills it. The response is a `BetaManagedAgentsSession` object describing the session.

**Comment 2: replace the authentication.** The bearer API key is the Claude API pattern. On Claude Platform on AWS the request is signed with SigV4, so use `--aws-sigv4` with the service name `aws-external-anthropic`, pass the access key pair through `--user`, and add the session token in `x-amz-security-token`.

**Comment 3: restore the version and beta headers.** Get Session lists `anthropic-version` (string), `anthropic-beta` (array of AnthropicBeta) and `anthropic-workspace-id` (string), and it marks all three as optional. Even so, the example calls for the Claude API, for AWS and for Google Cloud (Anthropic managed) each send `anthropic-beta: managed-agents-2026-04-01` together with `anthropic-version: 2026-10-21`. Please match them.

**Comment 4: name the workspace.** The AWS form of the call also sends `anthropic-workspace-id`.

**Suggested version:**

```bash
curl https://aws-external-anthropic.$AWS_REGION.api.aws/v1/sessions/$SESSION_ID \
    -H 'anthropic-version: 2026-10-21' \
    -H 'anthropic-beta: managed-agents-2026-04-01' \
    --aws-sigv4 "aws:amz:$AWS_REGION:aws-external-anthropic" \
    --user "$AWS_ACCESS_KEY_ID:$AWS_SECRET_ACCESS_KEY" \
    -H "x-amz-security-token: $AWS_SESSION_TOKEN" \
    -H "anthropic-workspace-id: $ANTHROPIC_AWS_WORKSPACE_ID"
```